**Why the first Claude Desktop deployment activity lists every stated setting**

An organization's Claude Desktop deployment configuration has a `version` number that starts at 1. For that first version, the Compliance API (`GET /v1/compliance/activities`) names by path all the identity settings and all the local-execution settings that the configuration states, still without values. These full lists are found in `identity_settings_changed` and `local_execution_settings_changed` of the `claude_desktop_deployment_configuration_updated` activity, the fields that otherwise hold the settings an update added, changed or removed.